**Q: Half our team lives in VS Code, some use JetBrains IDEs, and a few never leave the shell. Does everyone have to switch to Claude Desktop to use Claude Code?**

Nobody has to switch. The Code tab in Claude Desktop is one way in, and Claude Code is also available as a VS Code extension, a JetBrains plugin and a terminal CLI (command-line interface). All of them offer the same agent, so each person can pick by preference.

The shell users can install and start it like this, with their repository in place of `<your-repo>`:

```
curl -fsSL https://claude.ai/install.sh | bash
cd <your-repo>
claude
```

The draft launch email in Anthropic's Claude Code communications kit mentions these editor and terminal options in a P.S.